**Vendored code in the Anthropic SDK for Python: httpx-aiohttp**

To vendor a library is to keep a copy of its code inside a project's own tree instead of declaring the library as a dependency. The Anthropic SDK for Python, which provides access to the Claude API from Python applications and lives in the GitHub repository anthropics/anthropic-sdk-python, does this with httpx-aiohttp. The copy sits in `src/anthropic/_vendor/httpx_aiohttp/` and supplies the aiohttp-backed transport behind the SDK's `DefaultAioHttpClient`.

The NOTICE.md file in that directory gives the reason. The code is vendored rather than depended on so that the SDK's `aiohttp` extra, an optional set of dependencies, resolves from any package index.

Only part of the upstream library is carried over. The SDK takes the `httpx2` variant, which consists of three files from `src/httpx_aiohttp/httpx2/`: `__init__.py`, `client.py` and `transport.py`. They come from the published source distribution (sdist) named `httpx_aiohttp-0.2.0.tar.gz`. Upstream also has an httpx-1.x variant, and the SDK does not vendor it.

Vendored files are also treated differently from the code that the SDK's own tooling checks. The SDK's linting and type-checking skip them, an exclusion set by the `_vendor` entries in `pyproject.toml`. According to NOTICE.md, the purpose of the exclusion is to keep the copy easy to compare with upstream.